# How to write the tool loop for a thinking agent (Claude API, Python SDK)

This loop lets Claude call a tool, reason about the result and continue until it has an answer. It uses adaptive thinking, with `display` set to `"summarized"` so that thinking blocks carry readable text. The code assumes a tool definition named `get_record` and a dictionary `RECORDS` that maps IDs to record strings.

```python
client = anthropic.Anthropic()
messages = []

def ask(question: str) -> None:
    messages.append({"role": "user", "content": question})
    while True:
        response = client.messages.create(
            model="claude-opus-5-6",
            max_tokens=16000,
            thinking={"type": "adaptive", "display": "summarized"},
            tools=[get_record],
            messages=messages,
        )
        messages.append({"role": "assistant", "content": response.content})
        if response.stop_reason != "tool_use":
            break
        results = [
            {
                "type": "tool_result",
                "tool_use_id": block.id,
                "content": RECORDS.get(str(block.input["id"]), "Not found"),
            }
            for block in response.content
            if block.type == "tool_use"
        ]
        messages.append({"role": "user", "content": results})
```

1. Send the request with the tools and the full history.
2. Store `response.content` as the assistant message without filtering it, so the thinking blocks travel back with everything else.
3. Leave the loop when `stop_reason` is anything other than `"tool_use"`.
4. If Claude did call tools, gather one `tool_result` per `tool_use` block, matched through `tool_use_id`, into a single user message and go around again.

For a follow-up, call `ask` a second time. Because `messages` persists between calls, the earlier thinking is already in place and the function needs no edits.

The code shows the three habits of any agent with thinking: it selects blocks by `type`, returns each response whole, and only appends to the history. Developers who prefer not to maintain this code can use the tool runner, which performs the same loop for them.